**Auction catalogs: borrowed expertise and in-house expertise**

An auction house wants `claude-opus-4-7` to produce sale catalogs as Word files and to describe lots in the firm's own condition-grading vocabulary. Its developer expects two unrelated mechanisms, one for the file format and one for the grading rules.

A single feature, Agent Skills, covers both, and it comes in two kinds. Pre-built Skills are supplied by Anthropic for common document tasks, Word included. Custom Skills are ones a developer creates, which suits the grading vocabulary.

Either kind is a modular package of instructions, metadata and optional resources such as scripts and templates. They also work the same way: once a Skill is available in the environment, `claude-opus-4-7` uses it automatically when it is relevant to the request. The developer makes the pre-built Word Skill available, writes a custom Skill for condition grading, and lets requests draw on either.